**Q: My deploy script updates a Claude Managed Agents agent from Go and then logs `agent.Version + 1`. A colleague says that's guesswork. What should I log?**

Log the number from the update's return value. In the Anthropic Go SDK, `client.Beta.Agents.Update` returns two values: the updated agent and an error. After checking the error, read the `Version` field of the updated agent, which holds the new version number and prints with `%d`:

```go
updatedAgent, err := client.Beta.Agents.Update(ctx, agent.ID, anthropic.BetaAgentUpdateParams{
    Version: anthropic.Int(agent.Version),
    System:  anthropic.String("You review pull requests and suggest tests."),
})
if err != nil {
    panic(err)
}
fmt.Printf("Deployed agent version %d\n", updatedAgent.Version)
```

Keep the two variables apart. `agent.Version` is the current version that you pass into the call, while `updatedAgent.Version` comes back from it. A new version is created when the update changes the agent.